Leaving a session and switching scenes both call for the same cleanup in a Zoom Video SDK Unity app: the Unity wrapper and its resources are cleanly disposed of. The rule is worded "Cleanly dispose resources on leave or scene switch," and it is the sixth and final item in the operational sequence of the Unity Lifecycle Workflow, a document belonging to the partner-built Zoom plugin for Claude in Anthropic's knowledge-work-plugins repository.